Bartholomew consults for several organizations and has two complaints about Claude Code. In long fullscreen sessions, he scrolls up for the morning's discussion and finds that older parts have vanished. He also gets asked to approve the same organization settings again after signing back in.

Claude Code 2.1.224 addressed both. Compaction is how a long conversation is kept within the context window, and fullscreen mode used to hold only the most recent interval in scrollback. It now keeps the full pre-compaction history in scrollback across repeated compactions.

The managed settings approval prompt also stopped re-appearing after re-login or org switching. That change has a condition: the prompt stays away when the organization's settings are unchanged. Updating to 2.1.224 or later gives Bartholomew both fixes.